**Finding a session by its name or task**

When the Claude Code agents view lists many sessions, typing `n:` followed by some text narrows it to those whose name or task matches. This is the `n:<text>` filter, new in version 2.1.287 (October 1, 2026). From that version, collapsed sections no longer kept matches out of sight while a filter was applied, and Enter opened the first hit. A day later, 2.1.288 made Enter pick the best name match in place of the top row.